**Worked example: imports and forecasts in Zoom Workforce Management**

A developer needs to upload historical queue metrics to Zoom, inspect an import, and read forecasts. The paths come from `workforce-management.md` in the rest-api skill of the Zoom plugin, found under `partner-built/zoom-plugin` in Anthropic's knowledge-work-plugins GitHub repository. That inventory of the Zoom Workforce Management API takes its methods and paths from the `paths` object of the official Zoom API Hub OpenAPI document at https://developers.zoom.us/api-hub/workforce-management/methods/endpoints.json.

For the upload, the developer turns to the Imports tag and sends a POST. Its operation ID, the identifier of the operation in the OpenAPI document, is `Uploadhistoricalqueuemetrics`.

```http
POST /workforce-management/imports/historical-queue-metrics
```

Metadata about an import of historical queue metrics comes from a GET whose path places the `importId` between `imports` and `historical-queue-metrics`.

```http
GET /workforce-management/imports/{importId}/historical-queue-metrics
```

The reference gives this operation's ID as `Viewhistoricalqueuemetricimoprtmeta`, with "imoprt" spelled exactly that way, so a search of the file for that ID should keep the spelling.

Next the developer moves to the Forecasts tag, which has two endpoints. The first lists forecasts under the operation ID `Listforecasts`.

```http
GET /workforce-management/forecasts
```

The second gets a forecast for a scheduling group and needs two identifiers in the path, one for the forecast and one for the scheduling group. Its operation ID is `Getforecastofschedulinggroup`.

```http
GET /workforce-management/forecasts/{forecastId}/scheduling-groups/{schedulingGroupId}
```

Of these four operations, only the upload uses POST.